**Worked example: reading the Claude Tag on-call instruction against real incidents**

Anthropic's Claude Tag guide for startups (November 13, 2026) offers this starter instruction for an on-call Slack channel:

```
@Claude remember for this channel: monitor alerts and immediately triage each one in its own thread. Check for an existing ticket. Query the data first, then theorize, and separate what you verified from what you inferred. If it's real, name the likely root cause with links, tag the owner, and open a draft PR only if the fix is contained. If no action is needed, say so. After each incident, add what you learned to [lessons file].
```

The instruction orders the work: one thread per alert, a ticket check, data before theory, and verified findings kept apart from inferences. A draft pull request (PR) is conditional on a contained fix. In the setups the guide describes, Claude reads items as they land and investigates the codebase and tools available to it. When a fix is not contained, it routes the issue to the right person along with the investigation. A person reviews each fix before merge, and someone has to start an investigation from scratch only for genuinely new problems.

**Kikoff's broken sign-up** shows comparable steps. Claude traced the break to a backend change, sized the impact and named the team that owned the fix. Its draft PR was meant to make the app fail softly in the meantime. The fintech startup began with Claude contributing only when mentioned, and its biggest wins came after the team allowed Claude to jump in on its own.

**Campfire's missing answers** began with a tag from a person. At this builder of an AI-native ERP for finance teams, an engineer tagged Claude on a report that some of the AI agent's finished answers weren't reaching users. A PR was open 21 minutes later and merged the same afternoon.